State is kept in a Claude Managed Agents session: the transcript remains stored until you choose to delete it. This holds for the beta product, in which sessions run from reusable agent configurations. As a result, Claude Managed Agents is classed as not eligible for Zero Data Retention, abbreviated ZDR. Only self-hosted Managed Agents under Legacy ZDR fall outside that classification.